**Delaying a plugin monitor until a skill is used**

Left alone, a background monitor in a Claude Code plugin launches as soon as the session begins, and it also launches when the plugin reloads. Some monitors matter only once a particular skill is in play, such as a status poller that accompanies a deployment skill. To tie the launch to that skill's first run, put `"on-skill-invoke:<skill>"` in the monitor entry's `when` field, with the skill's name filled in. The session-start behavior corresponds to the default value, `"always"`.